Operators who route a self-hosted Claude Managed Agents server through their own model gateway handle a newly released model the same way as any other. Under the `gateway` value of `inference.provider`, all models are added to the settings by hand, so one that postdates the server's release is simply another addition. Make the change, restart the servers so that it applies, and note that the setting to edit is `model_map`.